Omar maintains a command-line tool that his operations team uses to remove Claude Tag Bundles from Slack channels and workspaces. He has been searching the raw error text for keywords to decide what went wrong, and that approach is fragile.

Detach Bundle, the beta Claude API organization endpoint `DELETE /v1/organizations/claude_tag/bundles/{bundle_id}/targets/{target_id}`, puts its specific error codes in a fixed place: the value of `error.details.error_code` in the response body. Its codes are `api_key_scope_missing`, `claude_tag_writes_not_enabled`, `compliance_configuration_restricted` and `organization_level_scoped_api_key_required`, each with HTTP status 403.

Omar can parse the JSON and branch on that field. His tool also needs a fallback branch, because this endpoint, like any method, can return the Claude API's general HTTP errors as well. A repeated detach returns 404 and deserves its own message.